A deck, design, or live artifact (interactive page) that's still in use outlasts its automatically deleted chat in Claude Desktop on third-party (3P) from 20.10192.0; older versions remove it regardless. The app keeps these items up to 30 days longer while a scheduled task's run is due or under way. Version 20.12914.0 or later also keeps them, within those 30 days and until a run of that task ends well, after a run fails or starts missing one of its folders or the bootstrap server's settings. "In use" means opened or changed by the user or Claude within the `chatSessionRetentionDays` period; an item untouched that long is deleted.